The `cma-server-keys` Secret stores the SMTP password for self-hosted Claude Managed Agents on Kubernetes; if `server.secretName` is set, use that name instead. Run the first command alone, type the password and press Enter, which keeps it out of shell history:

```bash
IFS= read -rs SMTP_PASSWORD
```

Then patch the Secret with the base64-encoded value. The patch keeps the Secret's other keys and prints `patched` when it works.

```bash
[ -n "$SMTP_PASSWORD" ] && printf '{"data":{"CMA_MAIL__PASSWORD":"%s"}}' "$(printf %s "$SMTP_PASSWORD" | base64 | tr -d '\n')" \
 | kubectl -n cma-server patch secret cma-server-keys --type merge --patch-file /dev/stdin
unset SMTP_PASSWORD
```